`session.status_run_started` is sent by Claude Managed Agents whenever agent execution kicks off, meaning on every transition of a session to `running`. One session can therefore produce several such webhook events, and the type is unsuitable as a first-start marker. A related type, `session.status_rescheduled`, reports that the session met a transient error and is retrying automatically. It differs from `session.status_terminated`, which reports that the session has ended.